On Claude Haiku 5.5, Anthropic charges one of two sets of per-token prices, and prompt length selects which one. A request stays on the lower set while its prompt is 100,000 tokens or fewer, and it pays the higher set once the prompt goes over 100,000 tokens. Prompt length here means the request's whole input. Tokens processed without the prompt cache count, tokens read from the cache count, and tokens written to the cache count as well.